Effort-matched projection estimates what an untested cell will cost in a search across Claude model tiers and effort levels. It works from billing texture: the tier's token prices times a measured token profile taken at the candidate's own effort, so a low-effort candidate uses a low-effort cell's profile. Borrowing the incumbent's profile from a different effort overstates the candidate by roughly the effort ratio. One measured case read 2.8× too high, and matching the effort reversed the verdict to cheaper than the incumbent.